A restaurant ordering assistant needs tonight's updates partway through a conversation: sold-out dishes, specials, kitchen closing time. The developer holds these as a list of short notes and wonders how many can go in one update.

With Claude Managed Agents (beta), a `system.message` event adds system-level context to a session whose model supports mid-conversation system messages. Its `content` field, called `Content` in the C# and Go SDKs, accepts 1–1,000 text items. Each note can be its own item, provided the list has at least one entry and no more than 1,000. In Python:

```python
client.beta.sessions.events.send(
    session.id,
    events=[
        {
            "type": "system.message",
            "content": [
                {"type": "text", "text": "The salmon is sold out."},
                {"type": "text", "text": "The kitchen closes at 10 pm."},
            ],
        },
    ],
)
```

An empty list falls outside that range, so skip the event when there are no notes.